**I'm new to the LogRocket plugin for Claude Code. Which of its tools show me what LogRocket resources I have, and which one takes a vague, general question?**

Two tools cover discovery. In the LogRocket plugin for Claude Code, `list_organizations` and `list_projects` are for discovering your LogRocket resources. General questions belong to a third tool, `use_logrocket`, which handles broad natural language queries. These are three of the plugin's six tools; the remaining three, `find_sessions`, `watch_sessions` and `build_metric`, deal with sessions and analytics data.